A nonprofit's tech volunteer moved a grant-planning artifact between Claude folders and wants to know whether anyone's access came or went. In the Compliance API feed (`GET /v1/compliance/activities`), the `claude_artifact_moved` activity offers two numbers. `member_gained_count` counts people with whom the artifact's folder, or a folder enclosing it, was individually shared after the move when none had been before. `member_lost_count` counts the reverse: individually shared before, none after.

Both show zero, and he nearly concludes that nothing changed. That would be a misreading. Only individual shares are counted; people reached solely through a group or organization-wide sharing are left out, so zero does not establish that nobody gained or lost access. A nonzero `member_lost_count` also has limits, since the people it counts may still reach the artifact by another route.